A head of infrastructure at a retail chain wants two colleagues to handle company-wide Claude sign-in settings day to day, while she alone decides who holds that authority.

Claude centralized management, in beta on Enterprise plans, has two roles for the parent organization, the level that represents the company. A parent organization owner can do everything at the parent level, including choosing who holds the owner and admin roles. A parent organization admin can do everything at the parent level except choose owners and admins. She stays an owner and assigns her colleagues as admins on the Admin roles page of the console at admin.claude.com. Every parent organization needs at least one owner. Both roles are separate from permissions in child organizations, the individual Claude organizations under the parent.